Planning execution after a deal closes, preparing materials for operating partners and building a value creation roadmap fit for a board are the three jobs one Claude skill from Anthropic is meant for. It ties revenue, cost and operational levers to an EBITDA bridge running from current to target EBITDA, and adds priorities for the first 100 days, targets for key performance indicators and frameworks for accountability. That skill is value-creation-plan, found at `plugins/vertical-plugins/private-equity/skills/value-creation-plan/SKILL.md` in the anthropics/financial-services repository on GitHub.